A new Design System artifact is an alternative destination for a repository that used to sync to standalone Claude Design, which has closed. When you run `/design-sync` in Claude Code and Claude asks where to sync, request a new artifact instead of supplying the moved design system's link. The drawback is duplication: if the old design system has already moved, or moves later, one design system ends up with two artifacts.